**Q: We need scheduled Sentry triage on Claude Managed Agents now, but our org rejects tokens tied to a user's OAuth approval. Any workaround?**

Yes. The README of the Sentry triage quickstart in anthropics/claude-quickstarts says the previous revision of the quickstart works for such an organization. That revision did not use MCP. It ran `sentry-cli` in the sandbox against Sentry's REST API, which accepts `Bearer` for org auth tokens, and it used an `environment_variable` vault credential.

The current revision goes through Sentry's hosted MCP server, which accepts org-issued tokens only as `Sentry-Bearer`, a scheme the vault cannot send. To read the earlier README from the repository's history:

```bash
git show 97c825e:managed-agents/sentry/README.md
```